`new AnthropicFoundry({ apiKey, resource })` creates a Microsoft Foundry client that authenticates with an API key. The class belongs to `@anthropic-ai/foundry-sdk`, Anthropic's TypeScript library for the Claude API via Microsoft Azure AI Foundry. Here `apiKey` is read from the `ANTHROPIC_FOUNDRY_API_KEY` environment variable, and `resource` is the name of your Foundry resource.

```ts
import { AnthropicFoundry } from '@anthropic-ai/foundry-sdk';

const client = new AnthropicFoundry({
  apiKey: process.env.ANTHROPIC_FOUNDRY_API_KEY,
  resource: 'example-resource',
});
```